**MCP Tasks**

MCP Tasks is an extension to the Model Context Protocol (MCP) that adds asynchronous execution for long-running operations. Some tool calls, such as CI pipelines, batch processing or human approvals, take seconds, minutes or longer. With the Tasks extension, an MCP server does not have to block until such work finishes. It returns a durable task handle, and the client uses that handle to poll for progress, to supply input when the server asks for it, and to fetch the final result even after reconnecting.